**Q: Our Claude for Government Config page has no Claude Code section, so the Bypass-permissions mode setting doesn't touch us, right? Why were members asked to restart Claude Desktop?**

That was true before Claude for Government release 2026.11.10.1. In that release, a breaking change made **Bypass-permissions mode** (Config > Integrations) apply to Claude Desktop 1.46388.1 or later in every organization, not only in organizations whose Config page has a **Claude Code** section. The setting is **Blocked** by default. Members whom it newly covered were asked to restart, and they can't use bypass-permissions mode until an admin sets it to **Allowed**. To give your members the mode, an admin opens Config > Integrations and switches **Bypass-permissions mode** from **Blocked** to **Allowed**.